Hoping to stop reprocessing a 40-page appliance manual on every customer question, a developer at a kitchen-equipment retailer adds one top-level field to her requests. The app uses Claude Fable 5.2 on Amazon Bedrock, and the next call comes back with a 400.

The field is `cache_control`. Placed at the top level of a request, it asks for automatic prompt caching, which Bedrock's `bedrock-runtime` endpoint rejects with a 400. Bedrock serves Claude Fable 5.2 and Claude Mythos 5.2 on that endpoint alone, so switching endpoints isn't a way around the error for either model.

Caching is still possible. She should remove the top-level `cache_control` and use explicit cache breakpoints instead, marking the caching points in the prompt herself. The same fix applies to any model called through `bedrock-runtime`, although automatic caching is listed as GA for Bedrock in general.